**Decision guide: reading the branches after a subpoena triage**

The `subpoena-triage` skill, part of the litigation-legal plugin in Anthropic's claude-for-legal repository, closes with a next-steps decision tree, which is a list of options from which the lawyer chooses. Its five default branches are draft the X, escalate, get more facts, watch and wait, and something else. Two questions drawn from the skill's stated limits are worth asking before choosing.

**Is this a grand jury subpoena?** If it is, escalation is the path. The skill does not handle grand jury subpoenas, which lie outside its triage scope. It escalates them rather than carrying on with the standard analysis, following the plugin's CLAUDE.md.

**Has counsel verified the rule?** The skill's rule research, called Step 0, produces the operative rule for the subpoena being triaged, and the deadlines in the triage come from that research. The skill does not validate rules across jurisdictions. It makes no independent check that the rule is current or that a local variant leaves it unchanged. For that reason the rule is flagged for counsel verification before acting, and a lawyer should settle that flag before relying on the rule, whichever branch is chosen.

**What if none of the five defaults fits?** The list is not fixed. The skill treats the five branches as a starting point and not a lock-in, and it tells Claude to customize them to what the triage produced. One of the defaults, "something else," already leaves room for a course of action that the other four do not cover.